About 1-3 seconds separate the moment a Claude Managed Agents (beta) session goes idle from the moment its outputs show up in a file listing. The delay comes from indexing. One or two more attempts are the recommended response to an empty list in that window, which opens with the `session.status_idle` event and affects `client.beta.files.list` in the TypeScript SDK. The call to repeat is:

```typescript
const files = await client.beta.files.list({
  scope_id: session.id,
  betas: ["managed-agents-2026-04-01"],
});
```